The AngelList plugin for Claude, listed in the Claude marketplace and built on AngelList MCP (Model Context Protocol), has two document tools: `get_document` and `download_document`. Documents are among the things AngelList says a fund manager can query after authenticating once, alongside capital accounts and distributions. AngelList's listing also says a user can ask for the underlying document to verify an answer.